**I own a Claude-powered app, and an engineer asked me to approve the eval inputs. What am I supposed to look for?**

First, ask to see the actual cases, all of them, because a summary isn't a basis for approval. Then skim with three questions in mind. Are these inputs representative of what the app really sees? Are obvious cases missing? Are there cases in the set that don't matter? Say what's off, have it fixed, and look at the set again before you say yes. If the set runs well past a hundred inputs, read a stratified sample and let programmatic checks cover the rest.